Rust stands apart among the Claude SDK languages because it ships without a tool runner. The tool runner is a beta helper, offered in Python, TypeScript, C#, Go, Java, PHP and Ruby, that runs tools when Claude calls them, handles the request/response cycle and manages conversation state. A Rust application takes over those jobs in a manual tool-use loop. Any change to a tool result before Claude sees it is also made in that hand-written loop.